Claude Opus 5 shows that a model upgrade on the Claude Platform does not always lower cost per solved task. Anthropic ran it and Claude Opus 4.8 at their shipped defaults and counted both over 478 problems of a SWE-bench Pro coding subset, priced as a customer is billed. Opus 5 solved 12 more points of tasks than Opus 4.8, and each solved task cost 21% more. The comparison sets two Opus 5 runs against one Opus 4.8 run.